**What happens when Claude Code's MEMORY.md index gets too big?**

*As I remember it, an oversized MEMORY.md just gets cut off with no notice. And do my HTML comments count toward the size warning?*

Both points changed in July 2026. MEMORY.md is the memory index, and it has a read limit. Claude Code 2.1.210 (July 14, 2026) made memory writes that leave the index over that limit produce an explicit error, replacing the silent truncation you remember. A day later, 2.1.211 (July 15, 2026) improved the over-limit warning for the memory index so that it measured only loaded content. Frontmatter and HTML comments were excluded from that measurement, so on 2.1.211 or later your comments don't count toward the warning.